`user.message` is how a client talks to the agent in a Claude Managed Agents (beta) session. Its content can be text, an image or a document. A different user event, `user.define_outcome`, sets an outcome that the agent then works toward. Whatever the agent says in response reaches the client as content blocks inside an `agent.message` event.